**Finding the flag for a traffic pattern in an MCP Inspector load test**

For load that is stepped or ramped, the MCP Inspector offers `--load-steps`, `--load-ramp`, `--load-step-by`, `--load-step-duration` and `--load-stop-on-breach`. Arguments that should differ between calls are handled by placeholders in argument values, `--load-args-file` and `--load-args-random`. Running a scenario calls for `--load-scenario`, while an open-loop run calls for `--load-open-loop`. All of these are added to a command that already includes `--load`.